Marisol, a data scientist, is piloting Claude against her team's gateway on a Windows laptop. While installing, she sees a prompt asking for administrator permission and wonders if she can dismiss it.

She shouldn't. For single-machine setup of Claude Desktop on third-party (3P), where one device is configured for third-party inference directly in the app, the first step is to install Claude Desktop from claude.com/download. On Windows, the administrator prompt has to be approved, either by Marisol or by an administrator on her behalf. Without that approval, Claude can't run shell commands in tasks, the work where it uses files and tools on her device.

One check comes before any of this: if her organization has already deployed Claude Desktop to that laptop, she should not install it there from claude.com/download.